**Upload and create options under Add when only skills are permitted**

The upload and create options under **Add** on the Plugins page of Claude Desktop depend on administrator settings in Claude for Government. If administrators let users create skills but do not let them add their own plugins, these options add skills only. In that configuration a user cannot use them to upload or create a plugin, the package that can also bundle slash commands, sub-agents, and hooks.